If you have something selected on the Claude Design canvas and no toolbar is floating above it, check whether the properties panel is open, since the floating toolbar exists only when that panel is closed. With the panel shut, press F6 until focus lands on the toolbar. Step through its controls using Tab or the arrow keys, and jump to either end with Home and End. Returning to the canvas without losing what you selected takes one press of Escape.